**Why the library marketplace can be missing from the list**

A script that searches a Claude Enterprise organization for its library marketplace may come up empty. That marketplace becomes visible only after a first item has been created in it, and creation in claude.ai counts just as creation through the Plugins API does. For other marketplaces, holding no plugins is no obstacle: you can read their IDs before the first upload, then use an ID as the upload destination or as a filter on the plugin list. The endpoint that supplies these IDs is `GET /v1/organizations/plugin_marketplaces`, which an Enterprise Admin API key with `read:plugins` can call.